**A thread in my Claude Code project jumped to Resolved and I never touched it. I thought only I could close threads. Is it gone?**

It isn't gone, and you aren't the only one who can resolve it. **Resolved** is the group for threads marked done in the **Threads** tab of the Overview pane, and a thread gets there in one of three ways. You can mark it done from the thread's menu. Claude can mark it done once you've taken the last step, such as merging its pull request. It also resolves automatically after a week with no activity.

To continue the work, reopen the thread from the same thread menu. This applies to Projects, in public beta on Pro, Max, Ultra, Team, and Enterprise plans.